**Q: One of my hookify rules is getting in the way this afternoon, but I'll want it back tomorrow. Do I have to delete the file and recreate it?**

No, the rule can be switched off and left in place. Every rule in the hookify plugin from Anthropic's claude-plugins-official repository lives in a `.local.md` file with an `enabled` setting in its frontmatter. To disable the rule temporarily, edit that file and set `enabled: false`. To re-enable it, set `enabled: true`.

There is also an interactive tool that enables and disables existing rules without hand-editing the file:

```
/hookify:configure
```

Hookify supports enabling and disabling rules without a restart.